On a packaging line, rejects are logged by the box, but the cost system holds a price per single piece. The plant controller wants a dollar figure for that part. The daily-production-report skill in the Claude for Manufacturing plugin leaves the part unpriced rather than converting it.

Scrap recorded in `box12` against a standard cost per `each` has no dollar figure until the plant says what a box holds. The skill tells Claude to report the quantity in its own unit, mark the dollar cell "unpriced — unit conflict," and name the conflict. It also forbids pricing the part two ways, such as "$5,465 if singles, $65,584 if boxes of 12", because both numbers are guesses and the larger one is the one that gets repeated. The plugin's `data-consolidate` skill, which joins the plant's data, applies the same rule at the join.